A consultancy builds menu-translation tools for two restaurant chains. One client's Terraform provider block uses the Claude API, and the other's uses Claude Platform on AWS. Both want a workspace encrypted with their own key, and the developer wonders whether one set of steps serves both.

In the Anthropic Terraform provider, both start by granting Anthropic access to the key and both use the `anthropic_external_key` resource, but the key is checked at different moments.

On the Claude API, apply `anthropic_external_key` by itself, then validate the key. After that, set `external_key_id` on the `anthropic_workspace`.

On Claude Platform on AWS, declare `anthropic_external_key` and set `external_key_id` on an `anthropic_workspace`. Here the act of attaching checks the key.

On either platform, an attached key can't later be detached or replaced.